`approvedByUser` asks your user whether a tool call may run, and `callTool` executes the tool. You write both for the TypeScript reference custom tool loop in Claude Managed Agents (beta). The loop passes each of them the tool name, the tool input and an `AbortSignal`:

```typescript
const approved = await approvedByUser(call.name, call.input, signal);
```

```typescript
text = await callTool(call.name, call.input, signal);
```

Each function should watch `signal` and stop what it is doing when the signal aborts.